A junior banker was told that his last peer comparison had too many colors, and he needs a calmer scheme for the next one. The comps-analysis skill in Anthropic's anthropics/financial-services repository gives Claude a default blue and grey palette for comparable company analysis spreadsheets. It holds that a clean sheet uses 3-4 colors in total and rules out greens, oranges, reds and multiple accent colors.

- Section headers get a dark blue background (`#1F4E79` or navy `#17365D`) with white bold text, shaded across the full row.
- Column headers get a light blue background (`#D9E1F2` or a similar pale blue) with black bold text, centered.
- Data rows have a white background.
- Statistics rows, such as Maximum and 75th Percentile, get light grey (`#F2F2F2`) with black text and left-aligned labels.

Dark blue, light blue, light grey and white make up the whole palette, unless the user's template says otherwise.